Flag changes belong on an incident timeline just as deploys do, so Claude is allowed to see a flag's current state and its history, though it never changes one. A human performs each ramp step, and each step is then verified with the bounded three-check watch (triage step 9) on the named metric. The reading goes through the `flags` binding and the prohibition is CLAUDE.md rule 1, as laid out in the deploy-rollout triage reference of Anthropic's On-Call Kit.